**Q: Do I have to say "build me an agent" word for word to start the `build-agent` skill in Anthropic's Small Business plugin?**

No. That phrase is one of several listed in the skill's description, which says to trigger `build-agent` whenever the owner describes something repetitive they wish were automatic. Other listed phrasings include "I do this every week," "automate this for me," "turn this into a workflow" and "I want this to happen every Monday." The description goes further and says to reach for the skill when an owner describes a routine even without asking for automation. An owner who simply explains a weekly chore is therefore within its intended scope. The skill's job is to turn that hand-done task into a named, reusable skill.